**Q: I want hosts outside the sandbox's allowlist refused outright, with no prompt. I added `strictAllowlist` to our repo's project settings and nothing changed. What am I missing?**

The field is right, but the location is wrong. `strictAllowlist`, part of the TypeScript Agent SDK's `SandboxNetworkConfig` (the sandbox's network settings), denies sandboxed commands access to hosts outside the network allowlist instead of prompting. It is only honored from user settings, managed settings, or CLI `--settings` settings. Project settings are ignored for this field, so move it to one of those three places.

Check two other conditions as well. The field defaults to `false` and requires Claude Code v2.1.219 or later. It also doesn't gate in-process tools such as WebFetch, which uses permission rules.